The Anthropic Software Directory Terms restrict how submitters describe their connection to Anthropic. Someone who submits Software (an MCP server, Skill folder, plugin, app, or other software, container, or data) to an Anthropic directory may not make any statement regarding the Anthropic Services that suggests partnership with, sponsorship by, or endorsement by Anthropic without Anthropic's prior written approval. The submitter must also comply with Anthropic's Trademark Guidelines at all times.